An analyst at a finance team pauses her spreadsheet presentation to answer a message, then carries on, but colleagues using the company's Windows meeting app no longer see her changes. The in-house developer checks his handler and finds it only reacts when a presentation first begins.

The Zoom plugin's screen share guide for the Zoom Video SDK for Windows lists "Share doesn't update" among common issues. The cause it gives is not handling the Resume status, which signals that a paused share has resumed. The solution is to subscribe on both `ZoomVideoSDKShareStatus_Start` and `ZoomVideoSDKShareStatus_Resume` in the `onUserShareStatusChanged` callback:

```cpp
case ZoomVideoSDKShareStatus_Start:
case ZoomVideoSDKShareStatus_Resume:
    SubscribeToShare(pShareAction, userName);
    break;
```

`SubscribeToShare` is the guide's example helper that subscribes to the share action's canvas.